Sofia organizes conferences and has kept one claude.ai chat going for weeks on her Pro plan. She connects a tool that compiles attendee exports, asks for one in that old chat, and the tool fails.

The export tool works only as an MCP task, a long job that a Model Context Protocol (MCP) server runs itself, reached here through a claude.ai connector. Not every existing chat has MCP tasks. On Pro, Max, Ultra, Team, and Enterprise plans, new chats in the unified Claude experience can get them, so Sofia should open a new chat and ask again. The same advice applies to a Cowork session: when a task-only tool fails there, try a new session.

Should the tool fail in the new chat or session too, she runs it from a Claude Code terminal session.